**Q: Which Claude activity types for (a) artifact access changes, (b) artifact views?**

For (a), use `claude_artifact_sharing_updated`. The Claude Compliance API records changes to who can access an artifact under that type, which means the artifact's sharing settings were updated. It is kept separate from `claude_artifact_published`, the type for new versions of an artifact, so filtering on the published type will not give you sharing changes. For (b), use `claude_artifact_viewed`, which records that an artifact was viewed. One request can fetch both:

```
GET /v1/compliance/activities?activity_types[]=claude_artifact_sharing_updated&activity_types[]=claude_artifact_viewed
```

Keep paging until `has_more` is `false`, since a page can hold fewer than `limit` activities while more remain.